A ski resort's operations assistant runs a snowmaking forecast that takes twenty minutes. Reading Anthropic's sample Python loop for async tools on the Claude Messages API, the developer sees this line and assumes that failed requests are covered for the whole run:

```python
client = anthropic.Anthropic(max_retries=10)
```

Ten retries is well above the Python SDK's default of 2. The higher value keeps a short API overload from ending the loop while a slow tool call is running in the application. It buys little time, though. The 10 retries usually take under a minute, or longer if the API says how long to wait.

If the last one fails, the loop ends and its `finally` block stops the running forecast. Work that has to outlast that needs more code: catch overload and connection errors, and resend while calls are running, with a delay and a limit.